A photo-archive tool has an agent that tidies up a workspace. The developer finds that the server blocks a cleanup step, although removing those old files is the whole point of the task. His instructions had only said "organize the archive".

In Claude Managed Agents (beta), the `auto` permission policy has the server evaluate each call, and one input is your intent: what you have asked for. The server takes that intent from the `user.message` events you post. Stating there that the old files should be removed can lead the server to allow a call that it would otherwise deny.

The effect has limits. A clear request can change the outcome but doesn't guarantee it, and the server rates some calls as high-risk no matter who asks. When it denies one of those, the client cannot override the decision.